**From task text to exit: following workflow runs**

To see a task through its dynamic workflow runs on Claude Managed Agents (beta), a client connects to the stream before sending the task text. It notes a run at `workflow_run.created` and drops it only at `workflow_run.status_ended`, since `workflow_run.error` leaves the run open. Custom tool calls with `evaluated_permission` `allow` get answered as they come. It stops when the session terminates or at an `end_turn` idle with no run open. Every other idle means more waiting, which leaves `budget_reached` and `retries_exhausted` to the developer's own code. Together these steps make up the run-following loop.